A security firm building a vulnerability-triage tool hears about Claude Mythos 5.2. Its developer has an ordinary Claude API account and assumes that swapping in the new model name is all it takes.

Access requires verification first. Only organizations verified through one of Anthropic's verification programs can use Claude Mythos 5.2, and the Cyber Verification Program (https://support.claude.com/en/articles/14604842) is one such program. There are two ways to ask for access: apply to the program that covers the firm's use case, or get in touch with the firm's account team. The Claude API ID is `claude-mythos-5-2`. In the meantime, Claude Fable 5.2 (`claude-fable-5-2`) is open to all Claude API customers, and Claude Mythos 5.2 is described as having the same capabilities as Claude Fable 5.2.